A git submodule sitting on a different commit from the one its repository records causes a Claude Code marketplace or plugin install to fail, a rule introduced on November 12, 2026, in version 2.1.323. Output on stderr from a plugin's install command got new handling in that release too, with a warning replacing the success message. The warning appears in both `/plugin` and `claude plugin install`.